An organization's default design system applies across Claude Design. A design system holds colors, type and components in one place in Claude, and once the organization has set a default, Claude uses it for any design that the team starts. The default is not mandatory for individuals: each teammate can set a personal default instead, or switch the organization's default off for themselves.